User profile deletion on Claude Platform comes after you've moved inference traffic off the profile's `uprof_` ID. For an end customer who is leaving, stop attaching the ID to their requests, then delete. For one who asked for erasure but remains your customer, create a new user profile, switch their requests to the new ID, then delete the old profile. If you offer that remaining customer zero data retention (ZDR), review Anthropic's documented rules on replacing a user profile before starting. A profile attached to a workspace has extra steps to check before you switch IDs or delete.